**Q: Default worker pool and default worker environment for Claude Code: what value types should my schema use for those changes?**

Use nullable, optional strings. In the Compliance API's `GET /v1/compliance/activities` response, these changes appear in the `updates` array of a `ClaudeOrganizationSettingsUpdated` activity under two types:

- `"claude_code_default_worker_environment_id"` for the Claude Code default worker environment setting
- `"claude_code_default_worker_pool_id"` for the Claude Code default worker pool setting

For both, `current_value` and `previous_value` are an optional string or null. They are not booleans, even though many neighboring Claude Code settings, such as `"claude_code_fast_mode_enabled"`, are. A schema that types every Claude Code update as true or false will fail on these two, so give them their own string case.